`inference.foundry.base_url` (`CMA_INFERENCE__FOUNDRY__BASE_URL`) points a self-hosted Claude Managed Agents server on the `foundry` provider at a Foundry resource through another address, for example a proxy. The URL ends in `/anthropic`. It is an alternative to `inference.foundry.resource` (`CMA_INFERENCE__FOUNDRY__RESOURCE`), which holds the resource's name, so set one of the two and not both. By default, calls go to `https://<resource>.services.ai.azure.com/anthropic`.